Sensitivity label reporting in the Compliance API covers Word, Excel, PowerPoint, and PDF files that members upload to a chat or project. The labels, known as MIP labels, are the classifications such as Confidential that organizations apply with Microsoft Purview Information Protection. Anthropic reads them out of the file, so Purview requires no setup, and there is nothing to turn on. The feature is in beta for Claude Enterprise organizations. Some organizations don't get labels, including those on a HIPAA-ready Enterprise plan or with zero data retention.